Anyone who wants to do SEO (search engine optimization) work, keyword research or competitor analysis from within Claude can find a plugin for those jobs in the Claude marketplace. The same plugin also handles traffic and market analytics, the analysis of backlinks and domains, and PPC, meaning pay-per-click advertising. It is called Semrush, it can be added to Claude, and its page is claude.com/marketplace/plugins/semrush.